**A few of us have an idea we'd love to build out together for MCP. How do we get a working group started, and do we need an Interest Group behind us first?**

Under SEP-1302 (created 2025-08-05, Final, preserved as a historical record of Model Context Protocol governance), you begin by filling out a template in the #wg-ig-group-creation Discord channel. It asks for four things:

- the Facilitator(s), who informally shepherd or speak for the group
- the Maintainer(s), official MCP steering group representatives, which is optional
- an explanation of the interest or use cases
- the first Issue, PR or SEP (MCP proposal) you intend to procure

An Interest Group, the discussion-oriented group type, isn't required. The explanation ideally comes from one, but it can come from anywhere.